A sales-automation startup has an onboarding script that sets up a container for the logins its agents use. The developer wants a custom policy that names only the operations the script performs.

In Claude Managed Agents, a vault is the resource that holds credentials. Claude Platform on AWS maps the top-level vault routes to these AWS IAM actions:

| Route | Action |
| --- | --- |
| `POST /v1/vaults` | `CreateVault` |
| `GET /v1/vaults` | `ListVaults` |
| `GET /v1/vaults/{id}` | `GetVault` |
| `POST /v1/vaults/{id}` | `UpdateVault` |
| `POST /v1/vaults/{id}/archive` | `ArchiveVault` |
| `DELETE /v1/vaults/{id}` | `DeleteVault` |

The script first lists existing vaults and then creates one, so it needs `aws-external-anthropic:ListVaults` and `aws-external-anthropic:CreateVault`. A later cleanup job would get `ArchiveVault` or `DeleteVault`, depending on which route it calls.